**Code review: a workspace rate limit report in Python**

The script under review uses the Python SDK and the Rate Limits API (part of the Claude Admin API) to print the limits that apply to a workspace.

```python
import anthropic

client = anthropic.Anthropic()

rate_limits = client.organization.workspaces.rate_limits.list(
    "wrkspc_01JwQvzr7rXLA5AGx3HKfFUJ"
)
for entry in rate_limits:
    for limit in entry.limits:
        print(f"{limit.type}: {limit.value}")
```

**Inherited limits are missing.** This call returns only overrides, the values stored on the workspace itself. With `include_inherited=True`, each entry lists every limiter type the organization has a value for on that rate limit group, plus any type the workspace overrides.

**Origins are unlabeled.** Once inheritance is included, each type shows up once, as the override if one is stored and as the organization's value if not. An entry can therefore mix them. Print `limit.source.type`: `workspace` marks an override, while `organization` marks an inherited limit whose `value` matches `org_limit`.

**Groups are unlabeled.** Use `entry.group.type` and `entry.models`, and guard the latter, since `models` is `null` for a batch group.

**Paging needs no change.** Iterating the result fetches further pages automatically.

Revised version:

```python
import anthropic

client = anthropic.Anthropic()

rate_limits = client.organization.workspaces.rate_limits.list(
    "wrkspc_01JwQvzr7rXLA5AGx3HKfFUJ",
    include_inherited=True,
)
for entry in rate_limits:
    models = f" ({', '.join(entry.models)})" if entry.models else ""
    print(f"{entry.group.type}{models}")
    for limit in entry.limits:
        print(f"  {limit.type}: {limit.value} ({limit.source.type})")
```

For a Claude Opus 5.5 group with two overrides, the output could show `requests_per_minute: 1000 (workspace)` and `input_tokens_per_minute: 500000 (workspace)` beside `output_tokens_per_minute: 800000 (organization)`.